**Finding the model ID of a listed agent**

A parser looking for an identifier like `claude-opus-5-5` in List Agents output must go one level deeper than the agent itself. In the sample response for `GET /v1/agents` (Managed Agents beta, Claude API), that identifier is stored under `id`, beside `effort`, `inference_geo` and `speed`. All four belong to the object held in the agent's `model` field, so reading `model` as a string would not match this shape.

```json
{"model": {"id": "claude-opus-5-5", "effort": {"type": "low"}, "inference_geo": "inference_geo", "speed": "standard"}}
```